**Callback redirects of the Claude Office add-in in a network capture**

`pivot.claude.ai/auth/callback` and `pivot.claude.ai/auth/gateway-callback` are the sign-in redirect targets to inspect when capturing Claude for M365 traffic on a test machine. The first carries either `code` and `state` (Google sign-in for Vertex AI) or `admin_consent` and `tenant` (Microsoft admin consent) in its query string. The second, used for MCP connector authorization, carries `code` and `state`. Here `code` is a one-time authorization code and `state` is a random value that the add-in generated before sign-in. An `access_token` parameter does not appear in these redirects.